**I was under the impression that Inference hooks and the Compliance API overlap completely, so we should pick one and drop the other. True?**

The overlap is in who uses them, not in when they act. Both serve security, legal, and compliance teams at Claude Enterprise organizations, which is why they often come up together.

Inference hooks address the moment before inference runs: Anthropic asks your AI security server, an HTTPS service that you or your security vendor operates, to allow or deny each governed request. The Compliance API addresses the time after the fact: you call Anthropic's API to retrieve activity, chats, files, projects, session transcripts, and users for audit and export.

A team that must both stop certain requests and review past usage has a use for each feature.